**Which file holds a plugin's MCP configuration**

By default, a plugin's MCP configuration goes in `.mcp.json` at the plugin root, and that default applies when `plugin.json` lacks an `mcpServers` field. A plugin can name another location through that field, for example:

```json
"mcpServers": "./config/servers.json"
```

In that case the edit is made to the file at the named path. This way of finding the config file, which begins with a look at `plugin.json`, comes from the cowork-plugin-customizer skill of Anthropic's cowork-plugin-management plugin.